**Q: A teammate told me leftover TODO comments and a missing license both count as unfinished items on the plugin-dev release checklist for slash commands. True?**

Your teammate is right, and the two items sit in different categories. The pre-release checklist in the marketplace-considerations reference of the plugin-dev plugin's command-development skill puts "No TODO comments" under Quality, together with no debug code, acceptable performance, security reviewed and privacy considered. "License specified" falls under Support, which also calls for a complete README, a troubleshooting guide, a support contact and a feedback mechanism. A Claude Code command that still has a TODO comment and no stated license would therefore leave one box unchecked in each of those two categories.